The report template of the claude-automation-recommender skill (claude-code-setup plugin, anthropics/claude-plugins-official) states where each kind of Claude Code automation goes. A skill is created at `.claude/skills/[name]/SKILL.md`. A hook is placed in `.claude/settings.json`. A subagent is defined in `.claude/agents/[name].md`. For the context7 MCP server, which provides live documentation lookup, the template gives an install command instead of a path:

```bash
claude mcp add context7
```